**Briefing: guardrails on `/law-student:customize`**

The `customize` skill lets a user of the law-student plugin (in Anthropic's claude-for-legal repository) edit the study profile that the plugin's other skills rely on. Its instructions place four limits on how Claude handles those edits.

**No deletion.** Claude is never to delete a section of the profile. A request to "drop" a class is met with an offer to mark it `[Archived — retain seed materials]`, along with an explanation of what changes in flashcard and outline behavior.

**Inconsistency gets flagged.** The profile's learning style group holds three settings: Socratic vs. summary, how much pushback the student wants, and whether the plugin rewrites work or only critiques it structurally. The neighboring outline preferences group holds the outline format (IRAC/CREAC/case-briefing style), the level of rule detail, whether to include policy discussion, and saved outline templates. When a change would make the profile contradict itself, Claude is to point out the tension. The skill's own example pairs a "summary-first" learning style with a "maximum pushback" Socratic setting.

**Weakening a guardrail gets flagged.** The rule of "no rewriting your writing" on `/legal-writing` and `/irac-practice` is described as load-bearing, on the grounds that the value lies in structural feedback, not ghost-writing. If the user asks to turn the rule off, Claude is to flag the request and confirm that the user understands the plugin will not write their work for them.

**One change at a time.** Claude handles the edit that was requested and does not re-ask the whole cold-start interview, the setup conversation that created the profile.